**`session.status_idle` is mostly absent while a run is running**

`session.status_idle` rarely appears in a Claude Managed Agents session (beta) with a running dynamic workflow run. The run holds the session at `running` even when none of its threads is working. The one exception is a `requires_action` idle, sent when no thread is working and one waits on your client. After the run ends, the session usually stays `running` through the agent's turn on the ending notice. A `requires_action` or `retries_exhausted` idle can come first, and an interrupt or the budget can hold the notice.